**My colleague on Max turned on bypass mode in the desktop app with a toggle. I'm on our Team plan, so shouldn't I just do the same?**

It works differently by plan. In the Code tab of the Claude desktop app, Bypass permissions requires the **Allow bypass permissions mode** toggle in Desktop settings on Pro, Max, and Ultra plans, which is what your colleague enabled. On Team and Enterprise plans, organization policy controls the mode instead of that toggle, so whether you can use it depends on your organization.

Bypass permissions (`bypassPermissions`) lets Claude Code run everything without a permission prompt, apart from a few exceptions, and deny rules still apply. It is intended for isolated containers and VMs only.